When an exported SVG has come out black, the SVG Logo & Icon Maker plugin for Claude includes a component meant for that situation. The same component applies earlier too, ahead of drawing or converting any SVG that must end up as a PNG, PDF or EPS file. Stickers, signs and diagrams are among the listed examples, along with logos, icons, badges and labels. The name of this component is svg-export.